**Q: I used to switch MCP servers on and off in Claude Code by @-mentioning them. I think that got removed. True? What replaced it?**

True. Claude Code 2.1.6 removed the ability to @-mention MCP servers to enable or disable them. The release note directs users to a slash command instead:

```
/mcp enable <name>
```

Replace `<name>` with the name of the MCP server. The habit of toggling a server with an @-mention belongs to versions before 2.1.6, and `/mcp enable <name>` is the replacement that the Claude Code changelog names for it.